**Knowing when a session is finished for good**

Yuki operates a scheduling assistant for a chain of clinics' front desks on Claude Managed Agents. Her monitor treats every error as temporary and keeps showing "reconnecting" for a session that never comes back.

The difference is visible in `retry_status`, the object inside a `session.error` event's `error` that tells the client what to do next. The Claude API's beta List Events endpoint (`GET /v1/sessions/{session_id}/events`) returns these events. When it reads as below, the session encountered a terminal error and will transition to the `terminated` state:

```json
"retry_status": { "type": "terminal" }
```

The other two values point elsewhere: `retrying` means the server is retrying automatically, and `exhausted` means only the current turn is dead. On `terminal`, Yuki's monitor should stop waiting for recovery and show the session as ending.